**Design note: two identifiers in a document assistant built on Agent Skills**

The assistant uses Agent Skills in the Claude Messages API through the Anthropic Python SDK. Users request a spreadsheet, ask follow-up questions and receive the file. Skills run via the code execution tool in a container, and the application tracks two kinds of ID.

**The container ID ties requests together.** A response includes a `container` object with `id` and `expires_at`. For the next conversation turn, the application places that `id` in the `container` parameter next to the Skills list and supplies the code execution tool once more. With `response1` as the previous reply, the value for Anthropic's Excel Skill is:

```python
container={
    "id": response1.container.id,
    "skills": [{"type": "anthropic", "skill_id": "xlsx", "version": "latest"}],
}
```

The ID matters equally within a single turn. When the API pauses a long-running Skill operation with the `pause_turn` stop reason, the continuation must include it, or the work moves to a new container and the turn's earlier files are lost.

**File IDs address individual documents.** Every file that a Skill creates gets a `file_id` in the response, and the application must fetch the content through the Files API with `client.files.download(file_id=file_id)`. A file-management screen draws on two more calls. Looping over `client.files.list()` yields all files, and the screen shows `filename` and `created_at` for each. A remove button calls `client.files.delete(file_id=file_id)`.

The application stores the container ID with the conversation and each `file_id` with the document it names.